**Claude Code install hanging in Docker: set a working directory**

If the Claude Code installer hangs when run in Docker, give it a working directory before it starts. In the Dockerfile this takes one extra instruction, placed ahead of the line `RUN curl -fsSL https://claude.ai/install.sh | bash` that downloads and runs the install script. The instruction to add is `WORKDIR /tmp`, which makes `/tmp` the working directory for the install.